**Design note: an internal escalation form for cloud account linking**

*Purpose.* Our admins link AWS accounts, Google Cloud projects, and Azure subscriptions in Anthropic's Verification Portal. When troubleshooting fails to fix a linking problem, we want one form that collects what Anthropic asks for before anyone sends a request.

*Required fields.* A request about an account that won't verify or link should carry three items, so the form makes each one mandatory:

| Field | What to enter |
| --- | --- |
| Organization | Our organization's name |
| Account | The ID of the cloud account |
| Message | The exact text that the admin received, pasted and not paraphrased |

“Couldn’t verify access” and “Account limit reached” are different messages with different fixes, and a summary such as “linking is broken” would hide which one occurred.

*Optional field: stage reached.* This one is our own addition, for internal triage. Linking runs through three stages in sequence: the admin identifies the account, grants verification access, and then verifies. The form lists those three so that a colleague can see how far the attempt went. That helps because an attempt that hasn't passed verification is saved only in the browser of the admin who started it.

*Routing.* The form offers two destinations, whichever cloud is involved. An admin may send it to our Anthropic account team or to Anthropic support, using https://support.claude.com/en/articles/9015913-how-to-get-support. The three required fields stay the same for both.